A contractor named Tomás wants to push a test-suite cleanup off his laptop and let it run remotely. Claude Code stops him with `Cloud sessions cannot be created from a --restricted session: they would not enforce it.` His session was started with the `--restricted` flag, and a cloud session would run outside that process without enforcing restricted mode.

He has two ways forward. The first always applies: run the task locally, in the restricted session he already has. The second applies only if he controls how the session was launched. In that case he starts a new `claude` session without `--restricted` and creates the cloud session from there. If someone else's script launched his session, running locally is the option left to him.